**Moving through the guided demo of the Agent SDK workshop**

Progress through the guided demo in Anthropic's `anthropics/agent-sdk-workshop` repository comes from repeating a short cycle: run the agent, read what it produced, then turn on the next switch in the Python file `config.py`. Every pass through the cycle begins with the same command, typed at the repository root:

```
./workshop demo
```

The agent's task on each pass is to prepare a company briefing.